Customers of a self-hosted email-header forensics tool type a model name into a setup wizard, and the support inbox keeps getting the same question: "What do I enter for Claude Mythos 5.1 on my cloud?" The developer decides to fill the field automatically from the platform the customer picks.

Three distinct strings cover all six platforms. Only the two Amazon Bedrock platforms add a prefix, and their prefixes differ from each other.

| Platform | Model ID |
| :-- | :-- |
| Amazon Bedrock | `anthropic.claude-mythos-5-1` |
| Amazon Bedrock (bedrock-runtime) | `global.anthropic.claude-mythos-5-1` |
| Claude API | `claude-mythos-5-1` |
| Microsoft Foundry | `claude-mythos-5-1` |
| Claude Models on Google Cloud (Google managed) | `claude-mythos-5-1` |
| Claude Models on Google Cloud (Anthropic managed) | `claude-mythos-5-1` |

The wizard can default to plain `claude-mythos-5-1` and special-case the two Bedrock choices. It should also state that Claude Mythos 5.1 is available only to organizations verified through Anthropic's verification programs.